**After switching from Claude Haiku 3.5 to Claude Haiku 5.5, an equality check on one of my tool arguments started failing, though the printed values look identical. What's going on?**

Check the end of the string for a newline. Claude 4.5 and later models, Claude Haiku 5.5 among them, keep trailing newlines in the string parameters of tool calls. A value with a final newline can look the same as your expected text when printed and still fail an exact comparison. Messages API code migrated from Claude Haiku 3.5 or Claude Haiku 3 that matches tool call strings exactly has to allow for these newlines, so review each such comparison.